**`session.status_idle` still follows a prompt custom tool result**

`session.status_idle` with a `requires_action` stop reason is emitted for a custom tool call even if your client already replied, in Claude Managed Agents (beta) sessions without async tools. You may send `user.custom_tool_result` for an allowed call the moment its `agent.custom_tool_use` event appears, and doing so doesn't cancel the idle event. Your client can simply ignore it. Should the client answer again, the server accepts the second result, but it changes nothing.